A reviewer is checking a skill for Anthropic's small-business plugin. One bookkeeping tool cannot do a step the skill needs, and the draft hints that a rival product would have been a wiser purchase. She needs honest wording that does not take sides.

The plugin's `shared/connector-neutrality.md` says limits are stated as capabilities, not judgments. It contrasts two sentences. "This connector has no bill-write path, so the entries are exported for keying in" is a capability. "Xero is read-only here, better if QuickBooks is mid-migration" is a ranking, and only the first kind is allowed. A skill says in one line what the connector cannot do and what the skill does instead, without comparing vendors. The file's examples of real limits are that MYOB holds no cash balance, a read-only ledger cannot post a journal, and Zoho Books holds no bill object, no bank feed and no report endpoints.